After switching AI assistants, a high school chemistry teacher named Devon notices that Claude has dropped one detail from his old service: he coaches soccer and has little free time on Thursdays. He has been retyping it at the start of chats.

Devon is on the legacy memory experience in Claude, which he can tell because his updated Settings layout shows a Generate memory from chat history setting. Claude's memory focuses on work-related topics, so an import may leave out personal details like this one. He can put the information in himself as a memory edit. He opens Settings > Your Claude, selects "Open" or "Manage" next to Claude's memory, and adds the coaching detail there as an edit. The same steps work for any specific information that he wants in Claude's memory.